Code with Claude: Extended San Francisco (May 7, 2026) had an agenda that included several Anthropic-led sessions. Among the workshops were "How we Claude Code" with Thariq Shihipar, "Ship your first Managed Agent" with Gagan Bhat, and "Agents that remember" with Tina Vachovsky. The agenda also listed a community general session led by Boris Cherny, Anthropic's Head of Claude Code.